**Q: Total beginner here. I opened my Zoom bot's webhook URL in the browser to see if it works and got "Cannot GET /webhook". So my server is broken?**

No, that message is normal. The Team Chat troubleshooting guide in the Zoom plugin for Claude (Anthropic's knowledge-work-plugins repository) explains that webhooks are POST-only, while a browser sends a GET request when you open a URL. To test the endpoint properly, the guide has you send a POST with a JSON body using curl:

```bash
WEBHOOK_BASE_URL="http://YOUR_DEV_HOST:4000"

# Use POST instead
curl -X POST "$WEBHOOK_BASE_URL/webhook" \
  -H "Content-Type: application/json" \
  -d '{"event":"test"}'
```